**Comparison: what four Claude Code interactions do after 2.1.305 and 2.1.307**

Anthropic's changelog for Claude Code changed several everyday interactions across these two versions. The table sets them side by side.

| Interaction | Version | Behavior now | Input from the user |
|---|---|---|---|
| `/artifacts` delete confirmation | 2.1.305 | `y` and `n` no longer answer it | 1 or Enter keeps, 2 deletes, Esc cancels |
| `/usage` warnings | 2.1.305 | Each warning is a one-line fix that names its source | `f` applies the fixes |
| Code Review subscription on a pull request | 2.1.307 | It can be ended without starting a new review | `@claude review stop`, or `off` or `pause` |
| Unparseable tool call | 2.1.307 | The call is retried up to twice before the turn ends with an error | The retries are made by Claude Code |

The two 2.1.305 changes move in different directions. The `/artifacts` prompt dropped the letter keys, and pressing Enter there keeps the artifact, so deleting takes a press of 2. The `/usage` screen gained a letter key, and its fixes are not confined to that command: the same ones appear in VS Code and in `/doctor`.

The two 2.1.307 changes both concern how something ends. A subscription started with `@claude review always` now has a comment that closes it, with no fresh review triggered. A turn that contains a tool call Claude Code cannot parse now gets as many as two retries before it fails.